Batch processing on the Claude API has a savings ceiling of 50% of eligible spend. Eligible here means traffic that meets two conditions: it runs on the standard service tier, and no one is waiting on the response. Requests with a person waiting are left out of the calculation. The batch discount should be confirmed against Anthropic's Pricing page before the ceiling is computed, and the lever is dropped from sizing if the target platform does not support it.